**A conversation about what sits beside a grade**

Two engineers were planning an extra results page (a static HTML page beyond `report.html`) for a hillclimb in the Claude API eval workflow, where a session proposes changes round by round and each variant is graded on train and held-out test cases.

"A bare grade tells me very little," the first said. "What goes next to it?"

"Two things: what the case expects and the grader's reasoning," the second answered. "Each has an exception."

"Start with the expected answer."

"The page is saved in the flow directory, the folder that holds the run's files. If the app under test can read that directory, expected answers stay off the page completely. If it cannot, they go beside the grade, subject to the held-out rule."

"Which says what?"

"The session that proposes changes must not see held-out content. That limits what the page can show about test cases, and whatever it does show about a test case cannot feed the next change."

"So if the page shows that a test case dropped, the session cannot write a fix aimed at it."

"Correct. The same rule produces the exception for reasoning. A train case gets the grader's reasoning printed beside its grade. For a test case, the judge explanation is a link to its file, not embedded text, and the proposing session does not open that file."

"Then our script needs to know each case's split, and we need to know whether the app can read the flow directory."

"Yes, and the split is recorded in `_state.json`."